**Q: Same request, no thinking settings at all, two different Claude models. One response had reasoning and the other didn't. Bug?**

That is expected, because the default depends on the model. When a Claude API request omits the `thinking` parameter (named `Thinking` in the C# and Go SDKs), the models split into two groups:

- **Claude 5 and later models, plus Claude Mythos Preview:** thinking is on.
- **All other models:** thinking is off.

Most likely one of your models falls in the first group and the other in the second. If you'd like thinking disabled on a model where it defaults to on, check that specific model first. Whether thinking can be turned off at all, and at which effort levels, varies from model to model.